**`remove_to_redeem`**

`remove_to_redeem` is an array of strings on a `not_applied` fallback credit status in the beta Claude Messages API. It lists the request fields to remove so that a retry can redeem the `fallback_credit_token`. The array is present exactly when `reason` is `variant_fields_present`, where it is never null or empty, and it is absent for other reasons. The retry that was already served stays billed at normal price, since nothing redeems retroactively. A corrected re-send inside the token's five-minute window can still redeem.